The web administrator for a regional bakery chain notices that the company's main web address expired last week and asks whether it is already gone. The portfolio skill in the ip-legal plugin of Anthropic's claude-for-legal repository tracks domains alongside trademarks and patents and describes the usual sequence. Domains renew annually or for multiple years, per registrar. There is typically a 30-day grace period, then a redemption period of about 30 days at a high fee, and then the domain drops. Those figures are typical, not guaranteed, and the skill warns that "A domain that expires can be sniped within the hour." Its deadline rules reflect publicly available requirements as of its build date, and it treats computed dates as reference only.